**Q: Is there an official sample somewhere that shows how to write a Claude Code slash command as a skill file?**

Yes. Anthropic's GitHub repository anthropics/claude-plugins-official contains a plugin called example-plugin, and inside it is the file `plugins/example-plugin/skills/example-command/SKILL.md`. It is an example of a user-invoked skill, meaning one that the user runs as a slash command, here `/example-command`. The file demonstrates two things: the options available in the frontmatter (the YAML block at the top of the file) and the `skills/<name>/SKILL.md` layout. Its frontmatter reads:

```yaml
---
name: example-command
description: An example user-invoked skill that demonstrates frontmatter options and the skills/<name>/SKILL.md layout
argument-hint: <required-arg> [optional-arg]
allowed-tools: [Read, Glob, Grep, Bash]
---
```